**Questions and answers about Kindora Funder Discovery**

*What is it, and who is it for?*
Kindora Funder Discovery is a plugin on the Claude marketplace. It is aimed at nonprofit leaders looking for funders who back causes like theirs, and it brings that funder research into the AI workflow they run in Claude.

*What benefit does the listing claim?*
Speed is the stated benefit. The marketplace listing describes the plugin as "helping nonprofit leaders discover aligned funders faster." Aligned funders are those whose giving goes to causes resembling the nonprofit's own.

*What does the listing say the results rest on?*
It points to real data on who funds causes like the user's.

*How many tools does the plugin list?*
There are eight. The list opens with `search_funders` and continues with `get_funder_profile`, `get_990_summary`, `get_foundation_grants`, `get_ntee_codes` and `get_funder_stats`. It closes with `list_tools` and `health_check`.

*Is more than one of the tools named as a search tool?*
No. Only `search_funders` has "search" in its name. Five other names start with `get_`, and the remaining two are `list_tools` and `health_check`.

*How does a nonprofit leader add the plugin?*
The Kindora Funder Discovery page on the Claude marketplace has an "Add to Claude" link that opens in a new tab.